Subtitle timing in a desktop caption editor depends on tiny numbers and exact pointer positions. One developer's wrapper answers "done" to everything Claude requests, so Claude gets nothing useful when it asks for a closer look or for the pointer's location.

In the computer use toolset (`computer_toolset_20260801`) on the Messages API, used here with `claude-opus-5-6`, the right `tool_result` content depends on the member tool called. Two members need an image back: `screenshot` and `zoom`. `cursor_position` is answered with the coordinates written as text. For the rest, such as `left_click` and `type`, a brief acknowledgment like `OK` suffices. An image result can carry base64 PNG data:

```json
{
  "type": "tool_result",
  "tool_use_id": "toolu_01Xf5W1sD8Q9aBcJ7kLmN2pQ",
  "toolset_name": "computer",
  "content": [
    {"type": "image",
     "source": {"type": "base64", "media_type": "image/png", "data": "iVBORw0KGgo..."}}
  ]
}
```